The `/goal` evaluator in Claude Code is the model that checks your completion condition after each turn. It judges only against what Claude has surfaced in the conversation, and it doesn't run commands or read files independently. Write the condition as something that Claude's own output can demonstrate. "All tests in `test/auth` pass" works because Claude runs the tests and the result appears in the transcript for the evaluator to read.